**Inference provider (Enterprise Admin Console, Connection page)**

**Inference provider** is a field on the **Connection** page under **Organization settings > Desktop 3P** in the Enterprise Admin Console. Together with the fields that belong to the chosen provider, it makes Claude Code in the terminal send its model requests to that provider or gateway. Two providers are exceptions to this routing: Claude Platform on AWS, and Claude Models on Google Cloud (Anthropic managed).